**We never brought our own certificates, so setup generated the CA for our MCP tunnel. What does the correct tunnel need before we switch our install over to its ID?**

A certificate authority (CA) that setup created needs two things on the correct Claude Enterprise tunnel: room under the tunnel maximums, and a setup token.

For room, have an Owner or Primary Owner look under **Certificates** on the correct tunnel's page in claude.ai. If two other CAs are listed there and aren't revoked, revoke an unused certificate on that tunnel to free a place.

After that, ask the Owner for a setup token from the same tunnel. Helm installs then store that token in a Secret named `tunnel-setup`.